**71, 72, 73, 74, and I'm told it's a plateau**

*Those are my scores over four consecutive hill-climbing rounds on a Claude app's eval. The intervals all overlap, sure, but the line goes up every time. Why shouldn't I write another prompt tweak?*

Point estimates that drift upward while their intervals overlap haven't moved outside noise. Across several consecutive rounds, that pattern means you are likely at a plateau, even though the numbers appear to climb. Spend the next round categorizing the remaining failures by root cause before making another content change. Buckets include an artifact gap (the model never had the fact it needed), grader disagreement, and harness or infrastructure trouble. Content rounds address artifact gaps, while grader and harness failures call for fixing the grader or the harness.